To reach an AI coworker, a person can use email, chat, tasks or comments in the workspace called Ambiguous. Sending an email is one route and messaging in chat is another. Assigning a task or writing an @mention in a comment also works. The Ambiguous plugin listing in the Claude marketplace names these four options, and it describes each AI coworker as working in the same apps as the rest of the team.